An export manager at a furniture maker is studying a foreign market. He needs search results for that country, readable text from retailer sites that build their pages with JavaScript, and background on possible distributors. He asks what kind of output he would actually get back from a web tool for Claude.

The Oxylabs Web API plugin for Claude, made by Oxylabs, lists three kinds of output. It returns search results for any country, so he can target the market he is studying. It returns full web pages as clean Markdown, a plain-text format with simple markup, and this includes JavaScript-rendered pages such as those retailer sites. It also returns company profiles, which serve his distributor research. All three come through the Oxylabs Web API.